**Why the audience check stays in a Python MCP verifier**

Confirming that a JWT was issued for a particular Model Context Protocol (MCP) server means reading the token's audience, and in a PyJWT-based verifier that is the job of the `audience` argument:

```python
claims = jwt.decode(
    token,
    signing_key,
    algorithms=["RS256"],
    issuer="https://auth.example.com",
    audience="http://localhost:3000/mcp",
    leeway=30,
    options={"require": ["exp"]},
)
```

The MCP Python SDK offers a second check that compares `AccessToken.resource` with `resource_server_url` and refuses a mismatch. That check sees only what the verifier returned, so it cannot replace `audience`. It is switched on with `"validate_token_resource": True` in `AuthSettings`, needs SDK 2.2, and is ignored by older releases.